A chat reply has a person waiting for it, while an overnight classification job may have nobody waiting at all. Work of the second kind is a candidate for batch processing, which trades slower turnaround for lower spend on the Claude API. Sorting an application's requests this way is the latency tolerance check, and it belongs in a cost profile estimated from code.